**A linked customer swears they never set a cap on our app, yet their billed requests stopped near month's end. Can a limit still be the cause?**

Yes. Linked billing, in beta under Claude Platform OAuth, is subject to two separate customer-side limits. One is the monthly spend cap for your app, which is optional and set by the customer. The other is the monthly spend limit on the customer's entire Claude organization. Hitting either one causes the Claude API to refuse requests billed to that customer, so an uncapped app can still be stopped by the organization's limit. Limits aren't the only usual causes: a lack of credit that can pay, or an ended connection, also leads to refusal. The API never bills you instead.